`types` is a path field in a Claude Code plugin's `plugin.json` manifest. It points to a `.d.ts` file that declares the `$.state` values and `$` nouns of a mod. Like every manifest path, its value is a string relative to the plugin root, the directory that contains `.claude-plugin/`. `"./custom/commands"` shows the form such a string takes.